While tidying up a crossword-clue generator, a contributor deleted a loop label that looked old-fashioned and shortened the exits to a bare `break`. Since then the Go program no longer leaves its loop when the agent's turn is done.

In Go, a plain `break` inside a `switch` ends only the switch. The Claude Managed Agents streaming loop for the Anthropic Go SDK (under `client.Beta`) decides when to stop inside its `AsAny()` type switch. That is why the `for stream.Next()` loop carries the label `events:`, which lets a case exit the entire loop with `break events`.

```go
events:
for stream.Next() {
    current := stream.Current()
    switch event := current.AsAny().(type) {
    case anthropic.BetaManagedAgentsSessionStatusIdleEvent:
        if event.StopReason.Type != "requires_action" { // otherwise the session is waiting on the client
            break events
        }
    case anthropic.BetaManagedAgentsSessionStatusTerminatedEvent:
        break events
    }
}
```

Execution then continues below the loop, at the `stream.Err()` check.